The warning about old keys and buckets in Enterprise Frontier Safeguards (EFS, beta) on Google Cloud's Agent Platform applies after three kinds of change: replacing a key or bucket setting, removing it, or turning it off. In each case, the Cloud KMS key or Cloud Storage bucket must keep working in Google Cloud, with the access that the customer granted. Anthropic still needs it for the data already stored. The project's data controls show how long to keep it.